**Q: Writing a runbook for Claude Managed Agents with workflow runs. What's the procedure after an idle with `retries_exhausted`?**

That stop reason means the agent's turn failed on an error. In the Managed Agents beta, your next step depends on what the session does afterward.

- **It goes `running` again.** If a workflow run (a background execution of an agent-written program) ended and the agent hasn't read its result yet, the server starts a new turn with no input from you. Wait for the next idle.
- **It stays idle.** Read the `session.error` event that came before the idle and fix the cause. Then either send a `user.message` or read each run's `result` yourself.

A runbook that treats this idle as final misses the first case.